Linked billing refusals in a Claude API message batch are free of charge and contained. Linked billing is the beta feature that lets an app bill Claude usage to a customer's own Claude organization, and Message Batches don't support it. A batched request marked for the customer is refused with an `errored` result and an `invalid_request_error`. Nobody is billed for that request, neither your organization nor the customer's. Every other request in the batch runs as usual.